Iccha Sethi, VP of Engineering at Vanta, said in the company's Claude case study that Vanta was exploring how to expand its Model Context Protocol (MCP) server integration to consumer-facing APIs and existing developer tools. Sethi envisioned workflows in which agentic coding tools could automatically fetch remediation instructions or highlight compliance issues needing attention. On generative AI in compliance and security, Sethi said: "This represents a shift-left approach, where compliance merges with security to become real-time and proactive."